An IT lead preparing a short training talk needs to explain, in a sentence, what the well-known information security standard asks of an organization. She checks how Anthropic's Operations plugin puts it.

The plugin's compliance-tracking skill, a file of instructions for Claude in the repository anthropics/knowledge-work-plugins, describes ISO 27001 as focused on information security. The skill names three key requirements for it: risk assessment, security controls and continuous improvement. This distinguishes ISO 27001 from the four other frameworks in the same table, whose focuses are service organizations, EU data privacy, US healthcare data and payment card data. For her slide, the IT lead can use the skill's three items as headings and attribute them to the skill. "ISO 27001" also appears among the skill's trigger phrases.